**Delete Skill Version (Claude API, beta reference)**

Delete Skill Version is an endpoint in the beta part of the Claude API reference. It removes one version of a skill. The request uses the HTTP `DELETE` method, and the path names both the skill and the version to be removed:

```
DELETE /v1/skills/{skill_id}/versions/{version}
```

In a real call, `{skill_id}` is replaced with the unique identifier of the skill and `{version}` with the value that identifies the version being deleted.